Every few minutes, a scheduled Java job checks on a long market-research agent and writes progress to a log. Holding a live connection open makes little sense for a task that starts, looks and exits.

Claude Managed Agents lets a client poll a session's events as an alternative to streaming them. In the Anthropic Java SDK, the beta `list` call returns the session's events, and `autoPager()` walks through the pages so that one loop covers them:

```java
for (var event : client.beta().sessions().events().list(session.id()).autoPager()) {
    System.out.println(event.type() + ": " + event);
}
```

`event.type()` reports what kind of event each entry is, which makes a handy log prefix. The loop reads past events, so a job that runs it repeatedly can remember event IDs to avoid logging entries twice. For output as it happens, `streamStreaming(session.id())` on the same events API opens a live stream.